**End-of-turn feedback and post-switch context in Claude Code**

Feedback that reaches Claude as a turn finishes, isn't treated as an error, and keeps the conversation going so Claude can respond to it comes from a hook on `Stop` or `SubagentStop`. Context that should follow a change of the session's model comes from a hook on `PostModelSwitch`, and Claude gets it with the first request made after that switch. In Claude Code, both use the field `hookSpecificOutput.additionalContext`.